Sofia builds scheduling software that dozens of gyms share on one AWS deployment. Her team is three developers with no security specialist, and she does not want the separation between gyms to rest on everyone remembering to filter every query correctly.

Her problem is tenant isolation: keeping each customer, or tenant, of a shared service apart from the others. The AWS Startups Solution Architecture plugin in the Claude marketplace includes a skill named multi-tenant-isolation. Its listing says to use it when designing or fixing tenant isolation for a multi-tenant SaaS on AWS, where a team with no dedicated security engineer must make a cross-tenant leak structurally impossible. The plugin's description also names isolation enforced in IAM rather than application code as a problem it covers. Since the skill applies to fixing as well as designing, Sofia can use it on her existing system.